# Briefing for administrators: scope and limits of sec-default's early-run check

sec-default, a mod that ships inside Claude Code, keeps the plugins a person installs from running the model's call before the permission check allows it. Its README calls this best effort and names `allowManagedModsOnly` as the control over a mod that means harm.

**What it records.** Every input the model sends, in any loop, is remembered once whole, for the newest 256 calls. The engine informs the built-in copy with a `tool.call` that runs nothing, fired beneath `turn.step` (before `session.append`, and in forks too) and when a replayed call starts.

**What it guards for the organization.** A person's mod cannot write in the folder of a mod that managed settings list, and a mod's file changes to the organization's saved settings are refused.

**Known limits of size and scope.**
- Calls older than the newest 256 are not covered.
- Content past an input's first 10,000 values is not covered.
- What a held child was sent ahead of its newest 65,536 characters is not covered.
- A reload of the plugin wipes its memory.
- The model's text and thinking are not calls.
- The rules asked belong to the session, not to a subagent.

**Known limits of disguise and route.** The README also lists commands that are encoded, split, written to a file first or handed over in the environment; wrappers missing from its list; other quoting or an added argument; other MCP tools that run code; a settings file's path built in pieces; links and other aliases of a path; a plugin's command hooks and MCP servers; and `$.http.fetch`.